To catch new Safety Cases soon enough to respond promptly, check Anthropic's beta Safety Cases API (Compliance API) regularly, following this cycle:

1. On the very first run, send no time filter.
2. Overwrite your stored copy of each returned case by its `id`. The API includes cases slightly older than the time you ask for, and it returns a case again once it closes or receives a Safety Notice from Anthropic.
3. Record the largest `updated_at` you have read.
4. Pass that timestamp on the next run in the `updated_at[gte]` parameter.